A quality reviewer at a contract research organization receives the back half of a generated trial protocol. She wants a countable way to tell whether anything was skipped.

The clinical-trial-protocol skill in Anthropic's anthropics/life-sciences repository sets quality checks that Step 4, the operations and statistics subskill, must verify before finalizing. Four of them concern completeness of Sections 8-11:

- Section 8 must contain all 9 AE/SAE (adverse event/serious adverse event) subsections, numbered 8.3.1-8.3.9.
- Section 9 must contain all 10 statistical subsections, numbered 9.4.1-9.4.10.
- Section 10 must include all operational subsections.
- Section 11 must include 30-60 references organized by category.

These sections are written to `waypoints/04_protocol_operations.md`. The reviewer can open that file, count the headings under 8.3 and 9.4, and tally the references against the 30-60 range.